When Claude Cowork should read from or write to a tool such as Figma, GitHub or Google Drive directly, that tool has to be connected first. The user decides what permissions and access Cowork receives. These links to outside systems are called connectors, and the place to add them in Cowork is Customize → Connectors. Cowork is more powerful once it can work with those systems itself.